A photo backup assistant felt sluggish in one case. Claude asked to pause for a long upload and, in the same response, requested the storage quota. The app delayed its answer, and the quota figure arrived late too.

With async tools on the Claude API, Claude pauses by calling the wait tool, and the application may hold that call, meaning leave it unanswered for a while. There are two cases in which it shouldn't:

- No call is running, so no result can arrive.
- The response also calls another tool. One message answers all of a response's calls, so holding delays that tool's first result. A server tool call or an MCP connector call with no result counts here too.

In every other case, hold the wait call until the earliest of three events: a running call has a result to send, the user sends a message, or the time limit passes.